**Briefing: finance fields that mislead in Airwallex and QuickBooks**

The connector notes in Anthropic's small-business plugin flag several finance tools whose responses can be misread.

**Airwallex unpaid invoices.** In `list_billing_invoices`, a `VOIDED` invoice still reports `UNPAID`, so the question "what is unpaid" needs two filters:

```
status: FINALIZED
payment_status: UNPAID
```

Rows identify the customer by `billing_customer_id`; `retrieve_billing_customer` supplies the name and email. The `number` field is Airwallex's own numbering, and the ledger invoice number, when present, sits in `metadata`. The date filters `from_created_at` and `to_created_at` take the `+0000` offset form, as the invoice list rejects a trailing `Z`.

**QuickBooks payables.** Intuit QuickBooks' `qbo_accounting_get_ap_aging_summary` nets vendor credits into its buckets and reports negative overdue totals with any books. The notes direct Claude to `qbo_accounting_get_ap_aging_detail` with `transaction_type` unset, bucketing the rows from there. A smaller point on the same connector: `qbo_contact_search_customer` takes `customer_name`, not `query`.

**QuickBooks profit and loss.** The response of `profit_loss_quickbooks_account` shows `totalExpenses`, `grossProfit` and `grossProfitMargin` as 0 / 100%. The real figures are in the rows and in `monthlyBreakdown`, which are the parts to read.

**QuickBooks payroll readiness.** For one and the same company, `qbo_payroll_get_company_payroll_readiness` can answer `has_employees: false` while `qbo_payroll_get_employees` returns a `total_count`. Claude is told to read both, report both, and stage nothing while readiness says not ready.